**Could someone show a complete Ruby `tool_runner` call against Claude Opus 5.6? My draft has `tools: [GetWeather, CalculateSum]` and I'm not sure about it.**

Add `.new` to each entry. The Ruby SDK's beta tool runner receives instances of your `Anthropic::BaseTool` subclasses, and your draft passes the classes. The other keywords are `model`, `max_tokens` and `messages`:

```ruby
client = Anthropic::Client.new

runner = client.beta.messages.tool_runner(
  model: Anthropic::Model::CLAUDE_OPUS_5_6,
  max_tokens: 1024,
  tools: [GetWeather.new, CalculateSum.new],
  messages: [
    {role: "user", content: "How's the weather in Oslo, and what's 12 + 30?"}
  ]
)

runner.each_message do |message|
  message.content.each do |block|
    puts block.text if block.is_a?(Anthropic::Beta::BetaTextBlock)
  end
end
```

The `is_a?(Anthropic::Beta::BetaTextBlock)` check picks the text blocks out of `message.content`, so only Claude's written output is printed.